A proposed allocation has to exist as a saved portfolio before the platform's performance comparison can read it. Claude for Financial Advisors therefore has Claude store the post-trade weights from the draft plan (Step 4) as a household called `"{Household Name} — Rebalance Review {YYYY-MM-DD} (Proposed)"`, reusing the advisor's earlier proxy and exclusion choices. No separate permission request is made: the Step 6 offer discloses the save, so an advisor who accepts the comparison has agreed to it. The save is part of Step 4b of the portfolio-rebalance-review skill.